Reaching someone at a particular company involves two steps: working out who the right person is, then getting contact details for them. A connector in the Claude marketplace covers both, identifying the person and supplying an email address and a phone number without the user leaving the chat with Claude. That connector is RocketReach.